**The `BetaManagedAgentsMCPOAuthRefresh` types**

Three object types for Managed Agents vault credentials in the beta Claude API share the prefix `BetaManagedAgentsMCPOAuthRefresh`. `BetaManagedAgentsMCPOAuthRefreshParams` holds the OAuth refresh token parameters for creating a credential with refresh support. `BetaManagedAgentsMCPOAuthRefreshResponse` is the OAuth refresh token configuration returned in credential responses. `BetaManagedAgentsMCPOAuthRefreshUpdateParams` holds the parameters for updating the OAuth refresh token configuration.